OSS Scanner is an opt-in service for open-source maintainers that Anthropic announced as available on Oct 8, 2026. The announcement appeared in the claude.com changelog under the title "OSS Scanner is now available for open-source projects." It described the service as new and as one that scans eligible open-source projects with Anthropic's strongest models at no cost. Because the service is opt-in, a project takes part by choosing to join.